**Q: I only want to block a couple of plugin MCP servers in Code sessions. Do I have to write a full allowlist first?**

No. In Claude Desktop on 3P, `deniedPluginMcpServers` works by itself: the app sets a Claude Code `deniedMcpServers` list holding your entries, whether or not `allowedPluginMcpServers` is set.

The allowlist key does more. `allowedPluginMcpServers` produces `strictPluginOnlyCustomization` set to `["mcp"]`, an `allowedMcpServers` list holding your entries, and `allowManagedMcpServersOnly`, whether or not `managedMcpServers` is set. With it, sessions also stop loading MCP servers that users define on Claude Code's side. Both keys reach Code sessions as managed policy, which overrides user and project settings but can be replaced by a separately deployed Claude Code policy.